**Beginner question: why does a linked Claude customer have two tokens with such different lifespans, and does renewing reset both clocks?**

They do different jobs in Linked billing (Claude Platform OAuth, beta). The access token calls Claude on the customer's bill and lasts at most 1 hour. The refresh token is what you trade for a new pair, and it lasts at most 1 year, counted from the code exchange when you linked the customer. Refreshing gives you a fresh access token but never extends that year, so link the customer again before it ends. Each refresh response reports the new lifetimes in seconds: `expires_in` for the access token and `refresh_token_expires_in` for the refresh token.